With the spring tournament over, an esports league's developer wants a few lines of Python that erase what Claude stored for the event's Slack channel.

The Claude Tag API does this. It is in beta and available to Claude Enterprise organizations only. Put the Enterprise Admin API key in the `ANTHROPIC_API_KEY` environment variable, then pass the channel's `slch_` ID to the Python SDK's delete call:

```python
import anthropic

client = anthropic.Anthropic()

deleted = client.beta.organization.claude_tag.slack_channels.delete(
    "slch_011CZkZmRt4vNq8sHbYw2KdX"
)

print(deleted.slack_channel_id)
```

The printed `deleted.slack_channel_id` is the ID of the channel that was removed. The API usually refuses a removal while Claude is on in the channel, so turn Claude off there first. The call is irreversible: it deletes the channel's configuration, sessions, memory, routines, and artifacts from Claude Tag.